Six months ago, a web agency agreed to share its developers' Claude Code sessions with Anthropic. Devon, the new managing director, wants to stop, and he wonders whether the agency is locked in and whether stopping wipes what was already sent.

The agency is enrolled in Anthropic's Development Partner Program, the voluntary program that lets Anthropic use an organization's Claude Code sessions to improve its services, including model training. There is no lock-in, because an organization can leave at any time. Leaving does not erase the past six months, though. Data the agency previously provided remains stored for up to two years. If the agency's account is on prepaid billing, an authorized admin exits through Claude Console by opening Settings > Privacy controls, finding the Development Partner Program section, and clicking "Leave."